Requests to "demonstrate skills", "show skill format" or "create a skill template", along with discussion of skill development patterns, are the stated triggers for one particular Claude Code plugin skill. Its body text extends the list to requests about creating or understanding plugin skills and to skill template or reference needs. The skill that declares these conditions is `example-skill`, part of the example-plugin in Anthropic's GitHub repository anthropics/claude-plugins-official.